The access token is the Zoom OAuth credential that authenticates API requests, as described by the oauth skill of the partner-built Zoom plugin in Anthropic's knowledge-work-plugins repository. Its lifetime is 1 hour, and that figure applies to all OAuth flows. In format it is an opaque string rather than a JWT (JSON Web Token). An application sends it in this request header:

```
Authorization: Bearer {access_token}
```